**Q: I remember `/effort status` in Claude Code saying "auto (currently high)" even when no effort was being sent, so I ignore the parenthesis. Still safe?**

Not on v2.1.304 or later. Before that version, `/effort status` printed `Effort level: auto (currently high)` even while Claude Code sent no level, which matches your memory. Now the two outputs mean different things:

* `Effort level: auto` means no effort level is sent.
* `Effort level: auto (currently <level>)` means a level is still sent.

This matters when you export `CLAUDE_CODE_EFFORT_LEVEL` as `auto` or `unset` so that the API's default applies to a supported model instead of Claude Code's. If the parenthesis appears, lift any cap on your effort level, such as a `maxEffortLevel` setting.